**Q: The forecast step in the close-month skill doesn't have an approval gate of its own because it changes nothing. Correct?**

Correct. In Step 2 of the close-month skill in Anthropic's small-business plugin, `cash-flow-snapshot` has no gate because the forecast is read-only. The approval that matters comes before it, when the owner signs off on the close.

The step takes the reconciled month as its historical base. Its inputs are the closed-month figures from Step 1: actual accounts receivable (AR) collection timing, actual fixed costs as coded, and actual settlement lag. From those it outputs a 30/60/90-day forecast with confidence bands and named risks.